**I assumed Aleph's delete tools for Claude were limited to dashboards and data-model things like dimensions. Nothing for spreadsheets, automations or connectors?**

They go further than that. Aleph, the finance data plugin in the Claude Marketplace, also lists these deletion tools:

- `delete_automation`
- `delete_block`
- `delete_custom_skill`
- `delete_folder`
- `delete_spreadsheet`
- `delete_mcp_connector`
- `delete_allowed_mcp_connector`

Spreadsheets and automations each have their own tool, as do blocks, folders and custom skills. Connectors have two separate entries, `delete_mcp_connector` and `delete_allowed_mcp_connector`, where MCP refers to the Model Context Protocol. These seven appear on Aleph's listing in addition to its dashboard tools, such as `delete_dashboard`, and its dimension tools, such as `delete_dimension`.